Follow one Java program through a Managed Agents job and its file calls change namespace along the way. Sending a file up, and later listing files, goes through `client.beta().files()` with `upload` and `list`. Attaching something to an open session, seeing what is attached, or detaching it goes through `client.beta().sessions().resources()` with `add`, `list` and `delete`. Pulling a file down is the one operation outside the beta path of the Anthropic Java SDK: it is `download` on `client.files()`.